**`skill-creator`**

`skill-creator` is a skill from Anthropic that helps people make skills of their own. A skill teaches Claude a workflow, such as the steps to follow and the defaults to use. `skill-creator` drafts a skill together with you and then runs it on test prompts. It is available in both claude.ai and Claude Code.